**Control levels by app category in Claude Code computer use**

Computer use in the Claude Code CLI lets Claude operate approved apps on macOS 14 or later, and its level of control varies with the category of app:

- **View only**: browsers and trading platforms
- **Click only**: terminals and IDEs
- **Full access**: most other apps

The feature needs an interactive session. It is offered on Pro, Max, and Ultra plans and is in public beta for Team and Enterprise.